Every time Olivia, a financial controller, tries to sign in to the Claude Office add-in, a window flashes open and closes at once. She never clicked cancel, yet the error details she copies for IT contain `user_canceled` in the raw error.

The debug command of Anthropic's claude-for-msft-365-install plugin says that a sign-in popup which closes immediately or loops means the tenant hasn't granted admin consent to the Claude app. The `user_canceled` value is the symptom of this in error pastes, because the broker maps any close that it can't classify to that value.

The fix sits with the administrators. Olivia's IT contact runs the plugin's consent command:

```
/claude-for-msft-365-install:consent
```

It generates the consent URL, which a Global Admin then has to approve.